An insurance firm's claims classifier goes through a shared internal wrapper that attaches a low randomness setting to every call, in the hope of steadier labels. Before pointing the classifier at Claude Opus 4.8, an engineer audits what the wrapper sends and finds custom values for `temperature` and `top_k`.

Those values need to go. At its May 28, 2026 launch, Claude Opus 4.8 (`claude-opus-4-8`) returned a 400 error when any of the sampling parameters `temperature`, `top_p`, or `top_k` was set to a non-default value. Setting just one of the three was enough to fail the request. Falling back one version would not help, since Claude Opus 4.7 behaved the same way. The fix is to change the wrapper so that it stops setting non-default values for all three parameters on requests to either model.